**The `tools` parameter in the Claude Messages API**

`tools` is the top-level request parameter in which a developer specifies client tools, meaning tools that run in the developer's own code. Every definition in it includes three fields. `name` holds the tool's name. `description` is detailed plain text covering what the tool does, when it should be used and how it behaves. `input_schema` is a JSON Schema object that defines the parameters the tool expects.

```json
{
  "tools": [
    {
      "name": "get_stock_price",
      "description": "Retrieves the latest trade price in USD for a ticker symbol on a major US stock exchange. Use it when the user asks for a stock's current price.",
      "input_schema": {
        "type": "object",
        "properties": { "ticker": { "type": "string" } },
        "required": ["ticker"]
      }
    }
  ]
}
```